# Questions before rolling out managed MCP servers to a mixed fleet

These answers apply to the `managedMcpServers` key in Claude Desktop on 3P.

**Can one configuration give a headers helper different paths per operating system?**
Yes. A headers helper is the executable that prints a server's request headers. Its Windows path belongs in `headersHelper`, with backslashes doubled in JSON, and macOS (`darwin`) and Linux paths belong under `platformOverrides`:

```json
"headersHelper": "C:\\Program Files\\Corp\\corp-sso-token.exe",
"platformOverrides": {
  "darwin": { "headersHelper": "/opt/corp/bin/corp-sso-token" },
  "linux": { "headersHelper": "/opt/corp/bin/corp-sso-token" }
}
```

Update macOS and Linux devices before moving their paths, since app versions that predate `platformOverrides` use the entry's own values.

**Can a local server ask the user something during a tool call?**
A local (`stdio`) server can do so with a form in Claude Desktop 20.12914.0 or later.

**Why did the first form fail?**
After each app start, the first call that shows a form still fails. Claude is told to make the call again.

**Why is the server's program running several times on one device?**
Following that first call, each task, chat, and Code session that uses the server starts a process of its own.

**What if the second process quits as it starts?**
Claude Desktop goes on with the first process, and forms still fail.

**How can an administrator avoid a harmful second process?**
Where another process would do harm, for example by using up a license, set every tool that shows such a form to `blocked` in the entry's `toolPolicy`, the key that sets each tool to `allow`, `ask`, or `blocked`.